Five tools under the heading of compliance appear in the tool list of an identity and fraud plugin in the Claude marketplace. Two have names ending in workflow: `didit_compliance_check_workflow` and `didit_compliance_generate_workflow`. The other three are `didit_compliance_interview_next`, `didit_compliance_profile_set` and `didit_compliance_requirements`. The Model Context Protocol server that is listed with these five tools is the Didit MCP server.